A developer linking a support ticket system to Claude through an MCP tunnel in Claude Enterprise gets a 403 from the setup component. He has tried three fresh setup tokens with the same result. The text beside the status decides whether another token can help.

* **`Permission denied`:** Another API key was stored instead of the setup token, or the organization's plan or compliance configuration rules out tunnels. The step to take is running setup with a new token.
* **`Tunnel management API is not enabled`:** This one goes to the Anthropic account team.
* **Any other message:** A new token makes no difference. The cause to look for is a restriction that the organization uses, so each one needs checking.

His log shows neither named message, so he stops creating tokens and reviews the organization's restrictions, such as the IP allowlist and Tenant Restrictions.